Platform support for Agent Skills (folders of instructions, scripts, and resources that extend Claude) is stable in four places: the Claude API, Claude Platform on AWS, Claude Models on Google Cloud (Anthropic managed), and Microsoft Foundry. Using them takes credentials for the Claude API or for a cloud platform that offers Skills. Foundry has two exceptions. Skills work only on Hosted on Anthropic deployments, and the skill version download endpoint, `GET /v1/skills/{skill_id}/versions/{version}/content`, is not supported there.